**`roles/claude.viewer` on memory stores, deployments and dreams**

`roles/claude.viewer` (Claude Viewer) can read but not change memory stores, deployments and dreams on Claude Models on Google Cloud (Anthropic managed). For these resources it holds six IAM permissions: `memoryStores.get`, `memoryStores.list`, `deployments.get`, `deployments.list`, `dreams.get` and `dreams.list`. The remaining permissions on them, with verbs such as create, update, archive, delete, run, pause, unpause and cancel, come with `roles/claude.user` or `roles/claude.admin` among the predefined roles. Dreams is a research preview feature.